# Lab exercise: a terminal storyteller with synchronous streaming (Anthropic Java SDK)

**Goal.** Build a small program that shows a story from Claude as it is generated. Streaming suits this job because each response chunk can be processed the moment it arrives, with no wait for the full response.

**Setup.** The default client is synchronous, so `createStreaming` returns a `com.anthropic.core.http.StreamResponse`. An asynchronous client would return an `AsyncStreamResponse` from the same package. The listings use the JDK 25 `IO` class for console output.

```java
AnthropicClient client = AnthropicOkHttpClient.fromEnv();

MessageCreateParams params = MessageCreateParams.builder()
    .maxTokens(1024L)
    .addUserMessage("Tell a short story about a lighthouse")
    .model(Model.CLAUDE_OPUS_5_6)
    .build();
```

**Task 1: see the raw events.** Open the call in a try-with-resources statement and iterate over `stream()`. Each printed item is a `com.anthropic.models.messages.RawMessageStreamEvent`. The line after `forEach` executes once no chunks remain.

```java
try (StreamResponse<RawMessageStreamEvent> streamResponse = client.messages().createStreaming(params)) {
    streamResponse.stream().forEach(chunk -> IO.println(chunk));
    IO.println("No more chunks!");
}
```

**Task 2: show only the story.** Two `flatMap` stages narrow the events. The first keeps content block deltas, and the second keeps the text deltas among them.

**Task 3: keep the result.** A `MessageAccumulator` rebuilds a `Message` from the events. In a synchronous pipeline it is attached with `peek`, placed ahead of the narrowing stages so that it records each event. An asynchronous stream would call `messageAccumulator.accumulate(event)` in its `subscribe()` lambda instead.

**Solution for tasks 2 and 3:**

```java
MessageAccumulator messageAccumulator = MessageAccumulator.create();

try (StreamResponse<RawMessageStreamEvent> streamResponse = client.messages().createStreaming(params)) {
    streamResponse.stream()
        .peek(messageAccumulator::accumulate)
        .flatMap(event -> event.contentBlockDelta().stream())
        .flatMap(deltaEvent -> deltaEvent.delta().text().stream())
        .forEach(textDelta -> IO.print(textDelta.text()));
}

Message message = messageAccumulator.message();
```